Jamal works on a translation agency's tooling and has to decide where an S3 folder of skills should appear inside the agent's sandbox. His candidates are `/mnt/workspace/skills`, `/skills` and `/mnt/style guides/`.

None of them is allowed as `mount_path` in an `s3_mount` skill entry of Claude Managed Agents on Amazon Bedrock (beta, `POST /anthropic/v1/agents`). The path must lie under `/mnt/`, and it cannot be `/mnt/workspace`, `/mnt/memory` or anything under either. It may contain only letters, digits, `.`, `_`, `-` and `/`, so a space is out. A trailing `/` is not permitted, and neither is an empty, "." or ".." segment.

The limit is 1024 characters in total and 255 per segment, where a segment is the text between two `/` or after the last one. This value passes:

```json
"mount_path": "/mnt/style-guides"
```